Putting a patient's name in an `enum` list, a `const` value, a property name, or a `pattern` regular expression places protected health information (PHI) where the Claude API protects it less than it protects prompts and responses. Such details should go in message content and nowhere else, since HIPAA safeguards apply there. The restriction exists because of schema caching: with structured outputs or tools marked `strict: true`, JSON schemas are compiled into grammars and cached apart from the messages.